**Q: I'm skimming the Canopy design spec in Anthropic's long-horizon coding agent demo. Am I right that label badges are filled with the label's full, solid color?**

No, the fill is a light tint. The Canopy build plan, `prompts/canopy/BUILD_PLAN.md` in the archived `riv2025-long-horizon-coding-agent-demo` repository, says that label badges use the label color at 15% opacity for the background. Badges in this JIRA-like app are pill-shaped, with a 10px radius, a height of 20px and 11px text at weight 500.

Avatars get equally specific rules. They are circles in three sizes: 24px (small), 32px (medium) and 40px (large). A 2px solid white border is specified for groups where avatars overlap, and initials appear in uppercase at weight 600.